**Changing a keyboard shortcut in Claude Code**

A user who wants different keyboard shortcuts in Claude Code edits a configuration file. No restart is needed afterwards, because changes are picked up and applied automatically. The file's path is `~/.claude/keybindings.json`. To reach it from inside Claude Code, run `/keybindings`, which either creates the file or opens it.